Priya, a platform engineer at a logistics firm, has been asked to give forty developers one company sign-in for Claude, with all model traffic leaving through a server her team runs. She has a blank file and no idea which keys to start with.

The Claude apps gateway fits this job. One YAML file, conventionally `gateway.yaml`, defines where it listens, how developers sign in, where inference goes, and which policies and telemetry apply. Anthropic's complete example of that file is meant to be copied: Priya deletes what she doesn't need and fills in her own values. The example sets the core sections and leaves the HTTP tuning blocks (`access_control`, `limits`, `timeouts`, `rate_limits`) at their defaults. With `access_control` empty, any client address is served.

She starts it with:

```bash
claude gateway --config gateway.yaml
```

The gateway reads the file once, at startup.